**Q: My SOQL is long but nowhere near 100,000 characters, so it's safe to send in the `q` parameter, right?**

Not necessarily. Two separate Salesforce limits apply, according to the `salesforce-api` skill reference in the `anthropics/claude-tag-plugins` repository. A SOQL query (Salesforce's query language) may run to 100,000 characters, but the request URI plus headers cannot exceed 16,384 bytes, and the encoded `q` parameter counts against that total. A query can satisfy the first limit and still break the second. For very long SOQL, the reference recommends a Bulk API 2.0 query job, which carries the SOQL in the POST body:

```
POST /jobs/query
{operation:"query"|"queryAll", query:"SELECT ..."}
```

The job is asynchronous: poll `GET /jobs/query/{jobId}`, then download the CSV results.